Chloe's writing app has an undo button that rolls files back to an earlier state after the agent has edited them. At one customer the button suddenly reports a refusal, while it works everywhere else.

The button calls `rewindFiles()` in the Claude Agent SDK for TypeScript. Version 0.3.331 changed that method to refuse when managed settings, which an administrator controls, contain:

```ts
fileCheckpointingEnabled: false
```

That customer's administrator has this value in place, so the refusal is expected, and Chloe shows an explanation instead of retrying.

The same release fixed a bug in which `rewindFiles()` deleted files after a restore had failed. For that reason she makes 0.3.331 the minimum SDK version for any build of her app that offers undo.